**I always mix up `invalid_grant` and `invalid_scope`. Which belongs to which grant test, and where do I see them?**

Look up each test's session ID in your servers' logs. On self-hosted Claude Managed Agents, both refusal tests for a workload authorization grant (beta) must show a `cause` of `grant_refused`, and the `answer` differs:

- `invalid_grant`: an agent that the authorization server doesn't know, using the same MCP server entry and vault.
- `invalid_scope`: the allowed agent, using a test vault whose credential adds only an existing scope that the agent can't have.

The scope test has one other way to pass. Without that log result, it counts only if the administrator confirms that they issued its token without that scope.